**Making managed settings the only origin of allowed domains (TypeScript Agent SDK)**

Domain allow entries written in user, project or local settings can be shut out so that managed settings alone decide what is allowed. In that mode, two kinds of managed entries count: `allowedDomains` values and `WebFetch(domain:...)` allow rules. The switch works only from managed settings, so a TypeScript Agent SDK application delivers it by way of the `managedSettings` option. It belongs to the `SandboxNetworkConfig` type, is `false` unless set, and is named `allowManagedDomainsOnly`.